An administrator who found a plugin's hooks and MCP servers loading after an update to Claude Code 2.1.326 (November 16, 2026) could look to one change in that release. Earlier versions refused an enabled plugin whose `plugin.json` had a malformed display field. Version 2.1.326 loaded such plugins together with their hooks and MCP servers, and the release told administrators that they should review the plugins they deploy.